`Enable Claude Tag in Slack` is usually the only switch that a Team plan admin sees on the Slack page of the settings for Claude Tag, Claude working in a team's Slack channels. On the earlier admin page it is called `Enable Claude Tag on Default Slack`. It turns Claude Tag on or off in the channels of every connected workspace at once. Team plans normally have no per-scope switches for individual workspaces or channels, although some exceptions exist.